**Who controls an agent's stored memories on the Claude API**

A developer who gives a Claude agent persistent notes chooses the location and the format of that data. This control follows from how the work is divided: Claude only emits tool calls describing the operation it wants, and the application's own code executes each one locally and returns the result. Tools that work this way are called client-side tools, and the Claude API memory tool (`memory_20250818`) is one of them.